Priyanka is moving her retail company's Claude app to a newly created Google login client. She planned to ask every store manager to sign out by hand first, so that no laptop would hold on to the old login.

In Claude Desktop on 3P with Google Cloud's Agent Platform (formerly Vertex AI), in-app Google sign-in handles this change on its own. When an administrator deploys a new OAuth client ID in `inferenceVertexOAuthClientId`, the app clears the stored refresh token, the credential saved from the user's earlier sign-in, and shows the sign-in page on next launch.

Priyanka's notice can simply say that the **Sign in with Google Cloud** page will appear the next time managers open the app. She also needs `inferenceVertexOAuthClientSecret` set together with the client ID, because with only one of them set the app shows no sign-in page.